To have a separate process approve each outgoing request, a host can pair its own decider process with the proxy from the Anthropic Sandbox Runtime (srt). Nothing is forwarded unless the decider allows it, and communication with the decider runs over an inherited descriptor. Incoming traffic arrives on a different descriptor, a listening socket the host provides, and each CONNECT is terminated inside the proxy process. This arrangement is the `srt proxy` command, which runs with no sandboxed child.